# FAQ: adding content to Cowork monitoring events

These answers cover Cowork OpenTelemetry monitoring on Team and Enterprise plans. Event content is chosen through the organization's **Content capture** checkboxes (not yet available to every organization) and through the `otlpContentCapture` key deployed to devices.

**I selected Tool inputs and saved. Why does an existing cloud session show none?**
The checkbox was clear when that session started. For chats and cloud sessions, content from such a checkbox comes only with a new chat or session.

**What about a Cowork session already open on someone's computer?**
It can stay on the selection it had at startup.

**Must I recreate scheduled tasks that run in the cloud?**
No. Tasks that already exist follow the save beginning with the next run that starts a session of its own.

**Can an old scheduled run produce content that I selected later?**
Yes, if a user continues that run's session. Its new events can carry content chosen after the run took place. With **Full model API traffic** selected, meaning the request and response bodies of calls to the model, those events can also hold the session's earlier prompts, responses, tool inputs, and tool results.

**I added `toolDetails` to `otlpContentCapture`. When does that apply?**
After Claude Desktop restarts on the device. A Cowork session that already runs in the cloud is unaffected by the edit. When a session follows both the key and a saved checkbox selection, its events carry only content that both include, so **Tool inputs** has to be selected as well.